# How to get a usable OpenSSH client onto a Windows PC for Claude Desktop

These steps prepare a Windows device so that Claude Desktop can run SSH remote sessions through Microsoft OpenSSH. They assume that `sshClientPath`, the key that names a specific SSH program, is not set.

1. **See what the user already has.** Sign in as the user, open a Command Prompt window, and run `ssh -V`. You are looking for a version string that begins with `OpenSSH_for_Windows_` and is at least 9.4.

2. **Look in the standard folders if that fails.** Run the check in these two places, in this order:

   ```
   cd /d %SystemRoot%\System32\OpenSSH
   ssh.exe -V
   cd /d %ProgramFiles%\OpenSSH
   ssh.exe -V
   ```

   Claude Desktop tries the `PATH` first and these folders afterward, and it uses the first usable client that it finds. Write down which `ssh.exe` that is.

3. **Install a client if none qualifies.** Either add the **OpenSSH Client** optional feature in Windows and install the pending Windows updates, or install Microsoft's newer build of OpenSSH.

4. **Confirm and restart.** Repeat the version check, then ask the user to quit Claude Desktop and open it again.

5. **Allow the programs.** In your application control policy, permit the `ssh.exe` that the version check found, together with the `ssh-keygen.exe` in the same folder.

6. **Move existing hosts if you want them on the new client.** To switch the hosts that the device already uses, set the `sshTransport` key to `system-openssh`.